Kwame manages the Google accounts for a mid-sized architecture firm. Several architects have told him that they want Claude to work with their Google documents, spreadsheets and presentations, and they ask whether anything has to be done on his side. The instructions he has found so far show an individual user signing in to Google.

The feature in question is Claude's Google Workspace connectors, which link Claude to Google's services and can be used to edit Google Docs, Sheets, and Slides live. These connectors have setup steps meant for a Google Workspace admin, which is the role that Kwame holds.

He finds those steps in the Claude support article titled "Use Google Workspace connectors", at https://support.claude.com/en/articles/10166901-use-google-workspace-connectors. The same article covers live editing, so it addresses both his admin work and what the architects asked for.